**Q: My resume-after-interruption code for Claude streaming looked perfect on the one prompt I tried. Anything else to watch for before shipping?**

Watch for repetition. When you resume an interrupted Messages API stream by sending the saved text and asking Claude to continue (a text-only method for Claude 4.6 and later models), the resumed text can sometimes repeat a phrase. A single trial may not show it, so test with the kinds of questions your users actually ask. One way to test is to interrupt on purpose: raise your own exception inside the streaming loop once the saved text passes 300 characters, resume, and read the joined reply. Remove that forced interruption from the app afterward.